**Worked example: a repeatable Monday status deck in Claude**

Priya sends her team leads a status deck every Monday and has been retyping the same instructions each week. She moves them into a skill, which is a set of instructions for one kind of work. Her format and her checks are saved once, and Claude follows them whenever she asks for that work.

She does not write the skill herself. She describes the process in a conversation, and Claude writes it:

> "Make a skill for my Monday status deck. Pull last week's updates from [the tool], make a five-slide Claude Slides deck for the team leads, and check each number against its source before you finish."

The request covers four points: where the updates come from, the kind of artifact, who reads it, and what to check before sending.

The next Monday she asks for the status deck, and the result opens as an artifact, a piece of work that sits beside the chat and has its own page. Artifacts can be started on the web, in the desktop app, in the mobile app or in Claude Code. Spotting a typo on her commute, she fixes it on her phone, because the mobile app can edit a doc, deck or design.

One lead wants a file, so she exports the deck to PowerPoint. Google Slides is the other example format for decks. Other kinds have their own formats: a doc can go to Word or Google Docs, a sheet to Excel or CSV, a whiteboard to PNG and an animation to MP4.